Two teams compare notes at a meetup. One runs a warehouse stock lookup tool for its own employees on Claude Platform, and the other runs a parts-catalog assistant on Claude Platform on AWS. Both want to end Anthropic's connection to an old Amazon S3 bucket.

In Enterprise Frontier Safeguards (EFS, beta), that means deleting the storage destination for the customer-owned bucket, and the rules differ by platform. The team on Claude Platform on AWS can't delete its destination, because a workspace has already used it. The team on Claude Platform can delete an Amazon S3 destination only if Anthropic's records show that its organization uses Claude for internal tools alone.

An organization that is blocked by either rule shouldn't simply strip out the bucket's IAM roles. It should talk to its Anthropic account team first, and remove Anthropic's access to the bucket only after that conversation.